A solo consultant wants Claude to handle both his Zoom meeting recordings and his Zoom documents. He has obtained a single credential and asks whether he must get a second one for the documents.

With the Zoom Plugin for Claude, from Anthropic's knowledge-work-plugins repository, the answer depends on scopes, the permissions attached to an OAuth token. The plugin uses `ZOOM_MCP_ACCESS_TOKEN` for the main Zoom MCP server and `ZOOM_DOCS_MCP_ACCESS_TOKEN` for the Zoom Docs MCP server; MCP servers are the Zoom-hosted services that give Claude live tools. If one OAuth token includes both the main Zoom MCP scopes and the Zoom Docs MCP scopes, both variables can use the same value:

```bash
export ZOOM_MCP_ACCESS_TOKEN="your_zoom_user_oauth_access_token"
export ZOOM_DOCS_MCP_ACCESS_TOKEN="your_zoom_user_oauth_access_token"
```

The allowance holds only under that condition, so he should check that his token carries both sets of scopes before reusing it.